Anthropic's agentic-coding benchmark, an internal evaluation, contains 370 repository tasks, and the tests belonging to each repository decide whether an attempt succeeds. For the API figures, a plain API agent did the work under a 128,000-token output cap, a limit on how many tokens the model can produce. When Claude Sonnet 5.5 ran the set on September 24, 2026, at `high` and at `medium` effort, that cap cut off none of its attempts.